A team of five that feels like a team of 15 is the image one nonprofit manager used for Claude's effect on staff capacity. His advice, as Anthropic's case study quotes it, was "If you want your team of five to feel like a team of 15, use Claude," and his reason was that "It allows more focused and precise work." The speaker was Montgomery County Food Bank's Marketing and Communications Manager, Jay Martin.